**Q: Got a Node example for fetching a Zoom Server-to-Server token?**

The OAuth flows guide in the Zoom plugin, a partner-built Claude plugin in anthropics/knowledge-work-plugins, includes one. It calls `axios.post`, encodes the body with `qs.stringify` from the `query-string` package, and reads `ZOOM_ACCOUNT_ID`, `ZOOM_CLIENT_ID` and `ZOOM_CLIENT_SECRET` from `process.env`. The Basic header comes from joining the client ID and secret with a colon and base64-encoding the result through `Buffer.from(...).toString('base64')`.

```javascript
const axios = require('axios');
const qs = require('query-string');

const getToken = async () => {
  const response = await axios.post(
    'https://zoom.us/oauth/token',
    qs.stringify({
      grant_type: 'account_credentials',
      account_id: process.env.ZOOM_ACCOUNT_ID
    }),
    {
      headers: {
        'Authorization': `Basic ${Buffer.from(
          `${process.env.ZOOM_CLIENT_ID}:${process.env.ZOOM_CLIENT_SECRET}`
        ).toString('base64')}`,
        'Content-Type': 'application/x-www-form-urlencoded'
      }
    }
  );

  return response.data; // { access_token, expires_in, scope, token_type }
};
```